**Q: Before I quote these numbers to my team, how exactly does the Claude Cookbook tool evaluation notebook calculate accuracy and its averages? Is anything weighted?**

Nothing is weighted. In the Python "Tool evaluation" notebook (September 10, 2025), `run_evaluation` uses plain sums and means over `results`, the list of per-task result dictionaries:

```python
correct = sum(r["score"] for r in results)
accuracy = (correct / len(results)) * 100
average_duration_s = sum(r["total_duration"] for r in results) / len(results)
average_tool_calls = sum(r["num_tool_calls"] for r in results) / len(results)
total_tool_calls = sum(r["num_tool_calls"] for r in results)
```

A task's `score` is 1 when the agent's final response exactly equals the expected one and 0 otherwise, so accuracy is the percentage of exact matches. The `total_duration` field is the task's running time in seconds, and `num_tool_calls` counts how often the agent called a tool. That count feeds both the per-task average and the overall total.